**Can my timeline assume strict model-then-tool ordering?**

*I've built agent timelines before, always as a single lane: model request, tool call, model request, never concurrent. Can I reuse that layout for OpenTelemetry data from Claude Managed Agents with async tools?*

A single lane won't hold this data. In the Claude Managed Agents beta (`managed-agents-2026-04-01`), when a session has async tools, the span of a call that the API runs can overlap model requests. A call and a model request may therefore occupy the same stretch of time, and a validator that rejects overlap would flag valid traces. Give calls and model requests separate lanes. For grouping, use the hierarchy: each such call span is a child of the turn span in which the call runs.